**Q: My guess is that removing one person from a Zoom Phone shared line group and removing several people share a scope. True?**

True. The granular scopes reference in the Zoom plugin for Claude (`skills/oauth/references/granular-scopes.md` in anthropics/knowledge-work-plugins) maps both "Unassign a member from a shared line group" and "Unassign members from a shared line group" to `phone:delete:shared_line_member:admin` or `phone:delete:shared_line_member:master`.

Adding people is a separate OAuth scope with the `write` action: "Add members to a shared line group" uses `phone:write:shared_line_member:admin` or `phone:write:shared_line_member:master`. The resource in these member scopes is `shared_line_member`, without the word `group`.